**Q: My reading is that Lokalise's 5% gain from Claude is a ceiling and covers only some languages. Have I got that right?**

Yes. The Lokalise case study on claude.com says the localization platform saw up to a 5% increase in translations ready to publish without post-editing, and the figure applies to selected language pairs. Post-editing is a translator's editing of AI output, and a language pair is a combination of source and target languages. The comparison point is Lokalise's baseline using other models. The Claude version that Lokalise integrated into its orchestration platform was Claude 3.5 Sonnet. According to the case study, the improvement translates directly to time and cost savings for Lokalise's customers.